# Slide decks as text: narration with Claude's vision

Retrieval-augmented generation (RAG) finds relevant content through embeddings and hands it to a model. Slide decks are awkward inputs for RAG because a deck exported as a PDF is multimodal, mixing words with charts and graphs, and introducing such PDFs into embeddings can cause problems. The Claude Cookbook recipe "Working with charts, graphs, and slide decks", whose Python code calls `claude-sonnet-5-5` through the Claude API, deals with this by converting the deck to text.

The conversion relies on Claude's vision capabilities instead of normal PDF text extraction, since Claude's view of the slides yields a text representation of much higher quality. The resulting text is called a narration.

A narration prompt puts Claude in the presenter's place. The recipe's example opens with "You are the Twilio CFO, narrating your Q4 2023 earnings presentation." It also sets a boundary: "Do not talk about any things, especially acronyms, if you are not exactly sure you know what they mean." A different kind of deck calls for changes that suit its nature, while the overall structure of the prompt stays largely the same.

The finished narration is then tested by questioning Claude with no PDF attached. This second, text-only prompt uses a new role, an expert financial analyst, and separates its inputs with tags:

```text
You are an expert financial analyst analyzing a transcript of Twilio's earnings call.
Here is the transcript:
<transcript>
{narration}
</transcript>
Please answer the following question:
<question>
{question}
</question>
```

The narration fills the `<transcript>` tags and the question fills the `<question>` tags. One of the recipe's checks asks whether the rate of quarterly revenue growth has been increasing or decreasing, and the sample answer, drawn only from the transcript, is "Decreasing."